When an `anthropic_beta_organization_webhook` resource is replaced by Terraform, the result is a new webhook endpoint that has a new signing secret. In the Anthropic Terraform provider the secret is not an attribute of this resource, so after every replacement it must be regenerated again through the API:

```
POST /v1/organizations/webhooks/{webhook_endpoint_id}/regenerate_signing_secret
```